**Each of our Claude models has its own system prompt and tool set. They're constants and never re-rendered, so we're safe with preserved thinking, right?**

Not necessarily. A replayed `thinking` block goes through a prefix check, which verifies that the conversation before the block is unchanged. When one model prefix-checks blocks that another model produced, a different `system` or `tools` value is a break, even if each value is fixed for its own model. For such a pair of models on the Claude API, send the same `system` and the same `tools` to both. Be careful with request diffs here too: with per-model prompts, a diff can flag a pair of requests the API accepts and pass one it rejects, so confirm against the API.